**Before I add Human Design from the Claude marketplace: am I right that it ships just a single skill? And does that skill build anything, or only design?**

That's right, the Human Design plugin's marketplace page shows one item under "What's included", a skill named `human-design`. According to its description, the skill both designs and builds interfaces, with the aim that they look made by a person for the product and not generated. The kinds of work it names are marketing sites, web apps, desktop and mobile apps, and online stores. The description also says where the look comes from: the skill derives a design identity from the subject.